**Glossary of six terms for the citations feature of the Claude API**

Citations let Claude point to the passages of supplied documents that support its claims. They are switched on per `document` block in a Messages API request with `"citations": {"enabled": true}`, and all active models support them.

**Chunk.** The smallest unit of a document that Claude can cite. The API produces chunks for plain text and PDF documents by splitting them into sentences. In a custom content document, every text block written by the developer counts as exactly one chunk.

**Custom content document.** A document whose `source` has the type `content` and carries a list of content blocks. Nothing is split further, so the developer's division of the material fixes how coarse or fine the citations are. It suits lists, transcripts, special formatting and cases that need more granular citations.

**`cited_text`.** The field of a citation that holds the exact supporting passage, for example "The sky is blue." It is separate from the `text` of the response block, which holds Claude's own wording of the claim, such as "the sky is blue". The value of `cited_text` does not count toward output tokens.

**`citations_delta`.** The delta type that delivers a citation in a streamed response. It travels inside a `content_block_delta` event, which is also the event type that carries `text_delta`.

**`file_id`.** A reference to a file uploaded through the Files API, equal to the `id` that the upload returns. A document needed in many citation requests can be uploaded once and named each time with `"source": {"type": "file", "file_id": ...}`.

**Search results.** First-class content blocks for passing the output of a retrieval-augmented generation (RAG) pipeline to Claude. Citation support is built into them.